An operations analyst at a logistics firm is charting how staff get documents out of Claude. She wants to separate files that Claude exported for someone from files saved off a page, and she has been guessing from timestamps.

The Compliance API activity feed answers this directly. Query `GET /v1/compliance/activities` for `claude_artifact_exported` activities and read `acted_through`, which is always present:

- `claude_tool` means Claude made the export. In that case `actor` identifies the person Claude acted for, or the agent Claude acted as.
- Null means the export came from an artifact's page or from its code.
- `unspecified` is also a listed value.

Values may be added over time, so her script should tolerate unknown ones. Her totals will not be exact export counts, because one export can record more than one activity and some exports by an artifact's code are not recorded.

```
GET /v1/compliance/activities?activity_types[]=claude_artifact_exported
```